Twelve-year-old twins share one freshly prepared handheld. They switch it on, watch lines of text rush past, and ask their grandfather how to find the snake game and how to get out of it again.

On an M5Stack device provisioned by the m5-onboard skill, from the cwc-makers plugin in Anthropic's claude-plugins-official repository, that text is a short boot log. After it scrolls, a launcher menu appears automatically. The menu lists every `.py` file in `/flash/apps/` plus the top-level `/flash/*.py` entries, so the installed apps are chosen from there. The arrow keys, or the keyboard's trackpoint-style cursor keys, scroll through the list. Enter launches the highlighted app. When one twin's turn is over, pressing ESC inside the app returns to the launcher so the other can pick something.